**Q: Claude in Chrome on a HIPAA-enabled Enterprise org: allowed? Covered?**

It is allowed, but with a coverage gap. Claude in Chrome is available to use in Claude Enterprise, and sending data to third parties through it isn't covered under Anthropic's Business Associate Agreement (BAA).

In organizations that have enabled HIPAA, the feature is off by default. An Owner can turn it on in Organization settings > Claude in Chrome. Administrators who enable it become responsible for ensuring that their workforce uses it in compliance with applicable legal obligations, so weigh that duty before changing the setting.